A health-benefits administrator uses Claude on more than one platform. One team is about to sign the agreement needed for a member-records tool, while another plans extra safeguards for an internal coding assistant. The platform lead wants to know whether the two decisions interact.

They do. HIPAA readiness requires a Business Associate Agreement (BAA) with Anthropic, and that BAA rules out Enterprise Frontier Safeguards (EFS), which is in beta, on two platforms other than Claude Platform on AWS. On Claude Platform on AWS, a BAA alone doesn't block EFS. Limits still apply there: an organization with HIPAA readiness turned on can't get EFS, and protected health information must never go to an EFS workspace. The lead keeps the records tool in a separate HIPAA-ready organization and weighs the BAA's effect on EFS before signing.